**Which Opus version's reasoning survives a change of model or account?**

A design that passes conversations between models, or between accounts (organizations, on the Claude API), behaves differently depending on which model wrote the thinking blocks. With Claude Opus 5.6, the API discards them on requests to another model or from an account that isn't the originating or a linked one. The version whose blocks move to several other models and aren't bound to any account is Claude Opus 5.5.